A protocol engineer named Hana distrusts lightweight decision processes. At a previous job, choices were made in hallway chats, nobody wrote them down, and objections arrived too late to matter. Now that she contributes to a Model Context Protocol (MCP) Working Group, she keeps a private notebook of what she thinks was agreed.

Lazy consensus, the default decision method in SEP-2149 (MCP Group Governance and Charter Template, created 2025-01-15, status Final), speaks to both worries. First, it documents decisions through an announcement/deadline structure, so the announcement and its deadline form the record. Second, it preserves blocking rights for substantive concerns, so a serious objection still has force.

For Hana, that means following the group's announcements, noting each deadline and raising substantive concerns when she has them. Contested or high-impact decisions are the cases for which SEP-2149 reserves voting. The SEP is a historical record of the accepted design.